**`client.beta.memory_stores.delete` and `.archive`**

`delete` and `archive` are separate beta methods for memory stores in the Anthropic Python SDK. `client.beta.memory_stores.delete(memory_store_id)` performs DELETE /v1/memory_stores/{memory_store_id} and returns a `BetaManagedAgentsDeletedMemoryStore`. `client.beta.memory_stores.archive(memory_store_id)` performs POST /v1/memory_stores/{memory_store_id}/archive and returns a `BetaManagedAgentsMemoryStore`. Each method takes the store's ID as its only argument. The snippet assumes that `client` is an SDK client instance.

```python
deleted = client.beta.memory_stores.delete(memory_store_id)
archived = client.beta.memory_stores.archive(memory_store_id)
```